# One lesson, three tiers: what Below, At and Above each receive

In the social studies templates of Anthropic's `k12-lesson-differentiation` skill (k12-teacher-skills repository), each tier has a column in the teacher plan's Tier Design table and its own worksheet. All three worksheets print the same source-analysis tasks. Each task is pulled individually from shared content and followed by a workspace block; for Task 1 the block is:

```json
{"type": "from_shared", "key": "t1", "label": "1"}
```

Task wording is never re-typed, and answer boxes are left out because writing space is added automatically. Every tier also gets one specific prompt in the Conferring move row, and each Scaffolds / extension cell is a fragment capped at 25 words.

## Below (Group A)
The Entry point / grounding cell names the 4–6 key vocabulary terms being addressed and reports the sourcing routine as either established or scaffolded through a type of annotation frame. The scaffolds cell lists the scaffolds in play. This is the only worksheet with scaffold blocks: no more than one per task, directly above it, headed "For Task N — ...", and faded according to the skill's rules R4 and R7.

## At (Group B)
Entry point / grounding is marked "—". The Scaffolds / extension cell names the At supports.

## Above (Group C)
Grounding points ahead to the forward standard in the state's vertical alignment, given as a code and a gist of no more than 10 words. The extension cell describes the extension and states which quality type from rule R7 it satisfies: new cognitive operation, historiographic or disciplinary insight, forward-standard preview, or open generative task. On the worksheet, a tier-only add-on such as the "Go further" extension appears as a separate headed section.